Customers of a small bicycle-parts shop keep emailing the same questions, and Mateo, who maintains the shop's Blazor site, wants a chat window where an assistant can answer them. He has not decided between a hosted model provider and Ollama. The DevExpress Blazor Components plugin in the Claude marketplace includes a skill for this job, devexpress-blazor-ai-chat. The skill generates and configures DevExpress Blazor AI Chat, the component named DxAIChat, which is an AI-powered chat UI for Blazor apps. Its description says to use it for building conversational assistants and for integrating providers such as OpenAI, Azure OpenAI and Ollama. OpenAI and Azure OpenAI are named alongside Ollama, so Mateo can add the plugin to Claude and work on the chat component with whichever of those providers he picks.